**How `supplier-quote-request` closes Chain 5 after receiving a supplier-caused flag**

Chain 5 of the claude-for-manufacturing plugin runs from a supplier-caused escape, meaning nonconforming parts reached a customer, to an alternate source. Its last step belongs to the skill `supplier-quote-request`, which acts on the supplier-caused flag emitted by `root-cause-capa`. The flag's contract sets four actions, performed in this order.

1. **Check the gate.** Look at the approval state first. Without `approved`, no outbound package is sent.

2. **Verify the revision.** Check the revision against the ERP item master, and treat a mismatch as a hard stop. The skill stops on any revision mismatch between the document library and the ERP item master, since sending a supplier the wrong revision is the classic and expensive error it exists to prevent. For this reason `part_revision` is required for sourcing although it may be null elsewhere. A flag arriving without it has no way to pass this step and blocks rather than degrading.

3. **Flag single-source risk.** Determine whether the part has exactly one qualified supplier and whether that supplier is the one implicated. When both hold, the contract says that this is the finding, and that it is usually more urgent than the sourcing package itself.

4. **Note requalification lead time.** An alternate supplier cannot simply begin shipping. The contract gives this as the reason that starting the alternate-source search early is where the value lies.